**Building a "jump to page" link from Claude's PDF citations. Should I add 1 to the page number, as with the other zero-based indices?**

Don't add anything: PDF page numbers in the Claude API citations feature already start at 1. A PDF citation has the type `page_location`:

```json
{
  "type": "page_location",
  "cited_text": "The exact text being cited",
  "document_index": 0,
  "document_title": "Document Title",
  "start_page_number": 1,
  "end_page_number": 2
}
```

Link straight to `start_page_number`. `end_page_number` is exclusive, so this object cites page 1 alone, and the last cited page is the end value minus one. `document_index` is the zero-based field here, and together with `document_title` it tells you which PDF to open. The `cited_text` passage isn't counted toward output tokens.